# Decision guide: where should a Managed Agents model change be made?

Moving a Claude Managed Agents (beta) agent to a new model always involves the same payload: a `model` object holding the new model's ID and each chosen setting, for example `effort`, `inference_geo`, or `speed` set to `"fast"` where the model supports fast mode. The right place for that object depends on how the agent is managed.

**Is the agent managed with `ant apply`?** Write the object into the agent's file. An update made by any other route causes your next `ant apply` to refuse to run.

**Is the agent managed with the Terraform provider?** Write the object into the agent's resource. If the resource still describes the old model, the next `terraform apply` changes the model back.

**Is it managed by neither tool?** Update it through the API. The Python SDK call takes the retrieved agent's ID and version, and `updated_agent.model` then reports the outcome:

```python
updated_agent = client.beta.agents.update(
    agent.id,
    version=agent.version,
    model={"id": "claude-opus-5-6", "effort": "medium", "inference_geo": "us"},
)
```

Whichever route applies, prompt edits and changes to the advisor (a second model the agent consults) travel in the same update as the model.

**Does your code override the model when it creates a session?** In that case there is one more place to edit. A session override names the model for that session, so the new model and its settings have to be set there as well as on the agent definition.